**Buddy in Claude Code: availability**

Buddy is a Claude Code feature that Anthropic announced in an entry on the claude.com changelog. The entry described Buddy as "now hatching" and named three kinds of account that could get it: Pro, Max, and Ultra. The announcement came with an end date, stating that Buddy was available on those accounts through January 3. Its exact wording was "Now hatching on Pro, Max, and Ultra accounts through Jan 3."